A Claude Skill can be created through ordinary conversation. The user tells Claude what the Skill should do and when it should activate, for example on requests for presentations, spreadsheets, HTML artifacts, PDFs or anything visual. The request also names the frameworks, standards and processes that Claude should follow, along with the reference files to include, such as a design interrogation checklist or a technique catalog. This requires code execution and file creation to be on in Settings > Capabilities > Skills.